After buying a small competitor, a homework-help company continues that product's saved chats on Claude Opus 5. An engineer spends days hunting for altered messages, because replies succeed without the inherited reasoning, and finds no edits.

One possible cause lies outside the history. Under preserved thinking, the Claude API can leave out a `thinking` block that another account produced if that account is no longer in good standing. The request still succeeds, and the model answers without that block's reasoning.

The rule applies to requests to Claude Fable and Claude Mythos models, Claude Opus 5, Claude Opus 5.6, Claude Opus 5.5, Claude Sonnet 5.6, Claude Sonnet 5.5 and Claude Haiku 5.5. It concerns where the block came from, so fixing history edits, such as making the conversation append-only, does not prevent it.